**Briefing: questions and answers about the Apify connector**

*What is it, and where is it found?*
Apify appears as a connector in the Claude marketplace. Its address is claude.com/marketplace/plugins/apify-connector, and the page offers a link labeled "Add to Claude" that opens in a new tab.

*What is the connector for?*
Its stated purpose is extracting data from any website. The work draws on Apify Store, which according to the listing holds thousands of scrapers (programs that collect information from web pages), crawlers (programs that follow links across pages) and automations.

*How does the listing describe Apify itself?*
It presents Apify as a marketplace of tools for web scraping, crawling, data extraction and web automation, and says that it is the largest such marketplace in the world. The phrase "world's largest" belongs to the listing and should be attributed to it when repeated.

*How many tools does the connector list?*
One. Under the heading "Tools," the marketplace page shows a single entry:

```
readme
```

The page gives the name alone, with no description of what `readme` does.

*Do "thousands" and "one" conflict?*
The two figures count different things. "Thousands" refers to the scrapers, crawlers and automations available on Apify Store. "One" is the number of entries in the Tools list on the connector's page in the Claude marketplace.